The browser use tool (`browser_toolset_20260801`), which lets Claude work with webpages in a browser that your application runs, has stable status on each of its supported platforms. They are the Claude API, Amazon Bedrock, Amazon Bedrock (bedrock-runtime), Claude Platform on AWS, Claude Models on Google Cloud (Anthropic managed), Claude Models on Google Cloud (Google managed), and Microsoft Foundry.